**Telling Claude that a refresh token no longer works**

Sometimes Claude sends a refresh request to a remote MCP server's token endpoint with a refresh token that has stopped being valid. How the endpoint reports the problem matters for avoiding refresh failures. A home-grown error code is the wrong choice, and so is `invalid_request`. The response should follow RFC 6749 and carry the error code `invalid_grant`.